**Q: I'm new here and keep seeing "RAG" mentioned alongside Claude projects. What is it, and what does it do for me?**

RAG stands for retrieval augmented generation. In Claude projects, it is a technology that lets a project store and access significantly more knowledge than it could before. The gain is up to 10x more capacity, and response quality is maintained as the project grows.

It matters once your project knowledge, meaning the files and information you've added to the project, approaches the context window limit, which caps how much content Claude can load at once. Claude then enables RAG mode automatically and retrieves only the relevant information for each question. The feature is available on paid plans: Pro, Max, Ultra, Team, and Enterprise.